An administrator who keeps Auto mode Code sessions in Claude Desktop on 3P from describing themselves to Microsoft Foundry, with details such as folder paths and a user name, by means of a variable needs to switch off **Allow Auto mode** ahead of February 16, 2027. On that date Claude Code's built-in safety check ends, and sessions request the provider's review despite a value of `0` in the variable, which is `CLAUDE_CODE_AUTO_MODE_SERVER`.